**`resources/read` and the `Mcp-Name` header**

`resources/read` is the Model Context Protocol (MCP) method for reading a resource identified by a URI in `params.uri`. On the Streamable HTTP transport, revision 2026-07-28, the required `Mcp-Name` header of this request carries that same URI, while `Mcp-Method` carries the method. A complete request looks like this:

```http
POST /mcp HTTP/1.1
Host: example.com
Content-Type: application/json
Accept: application/json, text/event-stream
MCP-Protocol-Version: 2026-07-28
Mcp-Method: resources/read
Mcp-Name: file:///projects/myapp/config.json

{
  "jsonrpc": "2.0",
  "id": 2,
  "method": "resources/read",
  "params": {
    "uri": "file:///projects/myapp/config.json",
    "_meta": {
      "io.modelcontextprotocol/protocolVersion": "2026-07-28",
      "io.modelcontextprotocol/clientInfo": {
        "name": "ExampleClient",
        "version": "1.0.0"
      },
      "io.modelcontextprotocol/clientCapabilities": {}
    }
  }
}
```